**Q: We already have pricing entries in `modelPricing` and in our gateway config. My understanding is that the new keys in Claude Code 2.1.334 don't break them. Correct?**

That's correct: the old keys still work. Claude Code 2.1.334 added keys in two places, with a different spelling style in each.

In `modelPricing`, the new keys are `cacheWrite5m` and `cacheWrite1h`, plus `longPrompt` for Haiku 5.5.

In the gateway's `pricing.overrides`, the additions are `cache_write_5m`, `cache_write_1h` and `long_prompt`.

Watch the casing when you edit: `modelPricing` uses camelCase, while gateway `pricing.overrides` uses snake_case. Existing entries that use the earlier keys can stay as they are.